Three hundred characters of a worker's reply, taken from the start and with newlines turned into spaces so that the entry stays on one line, serve as a query's abstract in a `/math-proof:siege` run. The text comes from the reply, not from the answer file. It sits in a line shaped "{Q} | status | abstract", where `{Q}` is the query stem. A re-run gets no second line; instead the existing one is extended with " | re-run: status | abstract", and that later status overrides the first. The math-proof plugin's skill keeps these lines in `index.md` in the run directory.